# Four mistaken beliefs about thinking blocks bound to a conversation

These corrections apply to Claude models with preserved thinking, including `claude-fable-5-2` and `claude-opus-5-6`. Their prefix check rejects a thinking block when the content before it has changed, and `thinking.block_binding.prefix_mismatch_behavior` (beta header `thinking-binding-controls-2026-08-01`) controls the outcome.

**"An error code identifies this failure."** It has no `error.details.error_code`, and its type, `invalid_request_error`, is shared by all 400 errors. As an exception to the advice not to match error text, test the `message` field for one phrase, since the rest can change, including the sentence naming what changed:

```python
def is_prefix_failure(message: str) -> bool:
    return "The block is bound to a different conversation" in message
```

**"Any thinking-related 400 clears with the setting."** It might not clear errors that lack the phrase. A message that ends right after "Invalid `signature` in `thinking` block" or says "cannot be modified" is a different problem, and so are messages about `budget_tokens`, `temperature`, or a prefilled reply.

**"`"drop_block"` cleans up my history."** The thinking stays in what you store. After removing a secret, personal data, or injected text from a conversation, delete the invalid thinking blocks by hand.

**"A test with no failures proves my code is safe."** A run without errors or `prefix_binding_mismatch` entries vouches only for the blocks checked in those sessions. It says nothing if the session contained no thinking blocks, if your code strips all thinking, if the model doesn't have preserved thinking, or if you omitted the beta header and the model might let failing blocks through with no error.